An IT administrator at a consulting firm is reviewing a request to let Claude work with the company's whiteboards and wants to know which operations concern whole boards and their context. The Miro connector's marketplace listing names its tools, the individual functions Claude can call through the connector. Five of them are the board and context tools:

```
board_list_items
board_create
board_search_boards
context_explore
context_get
```

The three with the `board_` prefix match abilities the listing describes: the Miro connector lets Claude build new boards from scratch and search across every board the user has access to. The other two, `context_explore` and `context_get`, carry the `context_` prefix. With these exact names in hand, the administrator can record them in the review.